A classification eval for a Claude app draws its metrics from the confusion matrix, the breakdown of predicted labels against true labels. Given a dataset with labeled positive and negative cases, it should report five numbers separately: overall accuracy, precision, recall, specificity and false-positive rate. One pass-rate is not an adequate substitute, since it merges different kinds of error into a figure that cannot show which kind changed.